Spending less time repeating oneself to Claude is the goal of a plugin that keeps track of personal context along with calendars, tasks and daily workflows. It reaches outside tools through connectors for Microsoft 365, Slack, Notion, Jira, Linear, Asana, ClickUp and Monday. Anthropic publishes it under the name productivity in anthropics/knowledge-work-plugins on GitHub.